**What does hitting the web fetch limit look like?**

*I'm writing error handling for Claude's web fetch tool in the Messages API. When Claude goes past `max_uses`, what comes back?*

The outcome depends on how the extra call was made. `max_uses` is the parameter that caps web fetches per turn. If Claude calls web fetch directly beyond that cap, the `web_fetch_tool_result` comes back as an error carrying the code `max_uses_exceeded`. If the excess call comes from code execution, the code execution run itself ends with an error. The second path is relevant for `web_fetch_20260209` and later, whose dynamic filtering has Claude run code to filter fetched content. A handler for those versions should cover both forms.